# Design note: side effects of cleaning up remote Code sessions in Claude Desktop on 3P

Claude Desktop on third-party (3P) stores its copy of an SSH or WSL Code session on the user's device, while Claude Code keeps its own transcript on the SSH host or in the WSL distribution. Separate settings age out each copy, and each carries a risk to plan for.

**Old app versions.** The device copy is deleted when `codeSessionRetentionIncludeSshAndWsl` is `true`, which extends the idle period in `codeSessionRetentionDays` to these sessions. Claude Desktop 18.19841.0 is the minimum version, and updates should come before the key. An older version that meets the unknown key can turn off other settings, and on Linux it can also leave automatic deletion of idle sessions off.

**Processes on the host.** Before deleting an idle session on a connected SSH host, the app ends the session's Claude Code process when it knows of no work in it. Work that is invisible to the app stops along with the process. A host that nobody has touched lately can still be connected, because the app reconnects at startup to the hosts that the user used most recently, no matter how long ago. WSL differs: the app doesn't end the process there.

**Transcripts and managed settings.** The transcripts need an age limit of their own, set on each SSH host and in each WSL distribution. Use `cleanupPeriodDays` in Claude Code managed settings, or `desktopSessionCleanupPeriodDays` in Claude Code's user or managed settings. New managed settings can replace the policy that Claude Desktop supplies, sandbox included, so add the key by the procedure "Add a key to Claude Code managed settings".